**Q: I've set up plenty of Claude integrations and like to check the tool list first. How many tools does Read AI expose, and which ones deal with meetings rather than folders?**

The Claude marketplace listing for Read AI, the AI meeting notetaker, names 15 tools in total. Tools are the named operations that the integration makes available in Claude. Six of them relate to meetings:

- `get_meeting_by_id`
- `list_meetings`
- `create_meeting_agent`
- `search_meeting_agent`
- `share_meeting_report`
- `open_microphone_recorder`

The other nine all have "folder" in their names, such as `list_folders` and `create_folder`. The listing gives these tools by name only, without parameters or descriptions.